Filling in a one-page technical brief for a board-game rules assistant, a developer needs three lines: how mature the backlog and shutdown calls are, where they work, and what happens to old conversations. The assistant will use Claude Managed Agents with self-hosted workers.

Maturity: monitoring and stopping self-hosted workers is in beta, under the beta header `managed-agents-2026-04-01`.

Platforms: it is available in beta on the Claude API, Claude Platform on AWS and Claude Models on Google Cloud (Anthropic managed). On the last of these, you write your own worker, which calls the Environments Work endpoints.

Stored data: sessions are stateful resources, and their transcripts persist until you delete them. Managed Agents is not eligible for zero data retention (ZDR), with one exception, self-hosted Managed Agents under Legacy ZDR. If the developer wants old playtest conversations gone, the brief should list deleting them as a task.